Getting from a full Grasp table or universe to a qualified, prioritized, ranked or top-N result is a screening job. It can apply to companies, buyers, targets, peers, competitors, acquirers, investors or deals. The Grasp plugin in the Claude marketplace assigns that job to a skill called screening-and-shortlisting, one of six it lists for deal work.